**Q: I moved some instructions out of CLAUDE.md into rule files, so now Claude Code only loads them when needed. Correct?**

A: That holds only if you scoped them to paths. Rules in Claude Code are markdown files in `.claude/rules/` that give Claude specific constraints or conventions. An unscoped rule behaves like CLAUDE.md: it always loads at session start and is re-injected when the conversation is compacted.

Anthropic notes that this can waste tokens, because the rule enters context even when it isn't relevant to the task at hand. Its June 2026 comparison rates the context cost of rules as medium, describing them as "Always-on unless path-scoped." Adding a `paths` field is what limits when a rule loads.